**Q: Just getting started with the MakeBox Telegram plugin for Claude, and I noticed something with "specialist" in its name. What is that piece for?**

You're looking at telegram-publishing-specialist, one of the components of the MakeBox Telegram Bot MCP plugin made by MakeBox AI. According to its Claude marketplace listing, it assists with authorized Telegram bot content. Its work is review: it looks over drafts and the destinations that they are meant for before a publication takes place, and that publication is one the owner has approved. Setting up and managing the bot through MakeBox is listed under a different component of the same plugin, telegram-bot-publishing.